**Q: Why do some of my Anthropic SDK spans have no `url.query`, even when the request clearly had a query string?**

Two rules can remove it. On an Anthropic SDK OpenTelemetry span for a request, `url.query` holds the URL's query string with only the query parameters that the endpoint defines. Other parameters are dropped, and the attribute is absent when no defined parameters are present.

The second rule applies in metadata-only mode: there, `url.query` is also absent when the query has a sensitive parameter, such as `email`. The whole attribute is left out in that case, not just the sensitive parameter. Whenever metadata-only mode leaves out `url.query`, the `url.full` attribute is absent as well.